**Retrieve Message Batch results on Claude Platform on AWS**

Claude Platform on AWS serves Retrieve Message Batch results from a regional host, `aws-external-anthropic.$AWS_REGION.api.aws`. The endpoint streams a Message Batch's results as a `.jsonl` file. The curl example signs the request with AWS credentials and names the workspace in a header:

```bash
curl https://aws-external-anthropic.$AWS_REGION.api.aws/v1/messages/batches/$MESSAGE_BATCH_ID/results \
    -H 'anthropic-version: 2026-10-21' \
    --aws-sigv4 "aws:amz:$AWS_REGION:aws-external-anthropic" \
    --user "$AWS_ACCESS_KEY_ID:$AWS_SECRET_ACCESS_KEY" \
    -H "x-amz-security-token: $AWS_SESSION_TOKEN" \
    -H "anthropic-workspace-id: $ANTHROPIC_AWS_WORKSPACE_ID"
```

Use `custom_id` to pair lines with requests, since order is not guaranteed.